**`Auto mode’s safety check was unavailable` and `Auto mode is unavailable`**

These two messages appear in Claude Desktop on third-party (3P) with an LLM gateway, after actions that show as `Blocked`. They mean that the session can't read the verdicts of the Auto mode review, the check that the model provider behind the gateway performs for Auto mode. To fix the problem, follow the guidance for the `server_unrecognized_result` row among the Auto mode check results in the diagnostic report.